**Reads succeed but additions fail on a long Claude Tag repository list**

A script fetches 1,240 write access entries for a Bundle and sends them back without trouble, then gets `400` once it appends a repository. Lists grow that long when people fill them in claude.ai. The beta Claude Tag API (Claude Enterprise only) tolerates the extra length for reading, resending and removing. For the append to work, the same request has to cut the list to 1,000 entries, the new one included. Otherwise Update Bundle Repositories returns `repository_limit_exceeded`.